Players of a text-based detective game loved how unpredictable the suspects sounded, and the developer achieved that by sending `temperature` and `top_p` in every Claude API request. He now wants to adopt API version `2026-10-21` and keep the lively dialogue.

That version removed `temperature`, `top_p` and `top_k`, and a request that still includes any of them returns a 400 error. Anthropic's recommended replacement has two parts: omit the parameters, and use prompting to guide the model's behavior. So the developer deletes both fields from his request builder and writes the intent out as instructions in the prompt:

```text
Give each suspect a distinct voice. Vary sentence length and vocabulary
between suspects, and avoid reusing phrases from earlier answers.
```

No other request parameter is listed as a substitute for the three removed ones. The prompt is where this steering now belongs.